`compaction_control` was a client-side feature of the tool runner in Anthropic's Python SDK. It had been deprecated for a long time, and Python SDK 1.0 removed it. Code that uses the tool runner with `compaction_control` needs updating for version 1.0. Since the release is a breaking one, Anthropic advises checking it before upgrading and provides a migration guide with before-and-after snippets covering every change.